**Q: Coming from a sales job, I'm used to long pipelines. Am I reading it right that crm-autopilot's lightweight CRM uses just four deal stages?**

You are. The crm-autopilot skill in Anthropic's Small Business plugin keeps the Stage column of its lightweight CRM to New, Quoted, Won and Lost, and states the rule as "Four stages, not eight." The lightweight CRM is meant for owners who have no CRM at all, and the skill's view is that those owners need to know what to do next rather than have a pipeline taxonomy, that is, a detailed classification of deal stages. It also gives a data-quality reason: more stages means more records sitting in the wrong one.